AI-generated rule statements are "sometimes wrong on elements or confused across jurisdictions," so a bar candidate should confirm a rule against their prep course outline or a jurisdiction-specific reference before committing it to memory. This warning, along with a statement that the rules and any cited cases came from an AI model and have not been verified, ends the explanation of every multiple-choice answer in MBE (Multistate Bar Examination) mode. It is the "Citation check" of `/law-student:bar-prep-questions`, a skill in the law-student plugin of Anthropic's claude-for-legal GitHub repository.